Reloading the page and then opening a new chat is the fix when Claude's beta new look fails to show on the first load after signing in or on a device being used for the first time. A separate case involves links to shared artifacts. In each of these situations, the layout that appears is the one called the old look.